**Stateless conversations and follow-up questions in the Anthropic API**

A stateless conversation, where each Anthropic API request is independent and no messages are stored, breaks down on follow-up questions. Suppose an application asks Claude "What is quantum computing?" and gets a good answer. It then sends a new request containing only "Write another sentence". Claude has no idea what that instruction refers to, because it has no memory of the quantum computing discussion, and it writes a sentence about something completely random.